**Values of `product` in Get Project Usage**

`product`, a row field of the Claude API's beta Get Project Usage endpoint (`GET /v1/organizations/analytics/projects`), identifies the product that a project's usage bills under. It has two named values: `claude_code`, and `chat_cowork_unified`, which stands for Chat and Cowork unified. When the product is not known, the field is omitted from the row. More values may be added, so parsing code should accept an unfamiliar string. The endpoint serves Claude Enterprise organizations and needs a key with the `read:analytics` scope.